**`bedrock_entrypoint.py` and `claude_code.py`**

`bedrock_entrypoint.py` is the entry point of riv2025-long-horizon-coding-agent-demo and acts as its orchestrator. It hands off to `claude_code.py`, a 2000-line agent session manager that runs the agent loop. Inside that loop the Claude SDK talks to Bedrock and code is written to disk. The repository's directory listing describes the two files this way:

```
├── bedrock_entrypoint.py          # Entry point: orchestrates everything
├── claude_code.py                 # 2000-line agent session manager
```